Two questions come up when a developer tunes Claude for a task. Did the latest prompt edit make the model better on a key metric? Is the model good enough to go into production? Answering either one takes measurement, because raising Claude's accuracy is empirical work that proceeds through continuous improvement. The tool for both is a good offline evaluation system, which the Claude Cookbook recipe "Building evals" (March 3, 2024) describes as critical to success.